**Science sites**, found in **Organization settings > Claude Science**, is where an Owner adds research sites such as PubMed and UniProt so that Claude Science (beta) can use them in Cowork. It is the second of two steps: the Owner first turns on **Allow network egress** in **Organization settings > Capabilities**. Adding the sites puts them on the organization's allowed domains. Claude can then send data to those sites, and some of them can pass that data on. The procedure applies to organizations with zero data retention for Claude Code and to those that keep **Chat and Cowork unified** off.